**`state.disabled.reason` in the Anthropic Terraform provider**

`state.disabled.reason` belongs to the `anthropic_telemetry_destination` resource, which manages an organization's OpenTelemetry destination: an OTLP/HTTP endpoint, its request headers, the contents of exported spans and the workspaces covered. The attribute is read-only. It records whether a caller or the API disabled the destination, and in the case where the API did so, it also says why. It is nested under `state.disabled`, one of the two branches of the resource's `state` attribute, the other being `state.enabled`.